**Matching a situation to a Claude Code session type**

You may need to fix something in a repository that was never cloned to your laptop, launch several tasks side by side, or begin work with nothing set up locally. Each of those needs points to a Claude Code cloud session. A different need arises when a task is already underway on your own computer and you want to continue it from a phone or a browser elsewhere, with the work still executing locally. The Claude Code feature for that case is Remote Control.